**Q: New to Claude Code in VS Code. When I highlight code in the editor, it gets added to my message, even when I only highlighted it to read it. Can I stop that?**

You can. Claude Code 2.1.300, released on October 14, 2026, added a VS Code setting named `claudeCode.attachSelection` for this purpose: it lets you stop text selected in the editor from being added to your messages. The setting was listed as a VS Code addition, so look for it among your VS Code settings under that exact name. If it isn't there, you may be on a release from before 2.1.300, when the setting didn't exist yet.